**Test output missing from an observability stack**

An organization that looks in its observability stack for the test output or build logs from a Claude session may not find them, because tool output, prompts, and responses are excluded from the OpenTelemetry export by default. Getting that content there calls for a careful look at configuration, since logging it can capture sensitive data and long output can be truncated. The settings to review, according to Claude Academy's AI-native SDLC playbook, are the content logging settings.